**Starting a Claude Code session with project state already loaded**

Developers who want Claude to know their git branch, recent commits, sprint backlog, TODO list or environment-specific configuration from the outset can have a command supply it. A one-liner such as the following prints the repository status, a separator and the TODO file:

```
git status --short && echo '---' && cat TODO.md
```

For that output to reach Claude, the command is registered under the hook event that fires whenever a Claude Code session starts or resumes, since that event turns stdout into conversation context. The event is named SessionStart.